The `session.error` event reports a failing Model Context Protocol (MCP) server in Claude Managed Agents (beta). Its `mcp_server_name` identifies the affected server, and it also includes a `retry_status` (Java, PHP: `retryStatus`; C#, Go: `RetryStatus`). For MCP failures the error type takes one of two values: `mcp_connection_failed_error`, when the server could not be reached or the organization turned off the MCP connector, and `mcp_authentication_failed_error`, when authentication with the server failed.